**Troubleshooting a cash-flow-snapshot forecast**

The cash-flow-snapshot skill in Anthropic's small-business plugin warns Claude about several connector problems that distort a cash forecast. Each symptom below is paired with its cause and the remedy the skill prescribes.

**Payables from QuickBooks come out negative.** The accounts payable (AP) aging summary nets vendor credits against what is owed, so the skill never relies on it. The AP total should be read from the A/P line of the balance sheet.

**The QuickBooks AP detail call overflows.** This happens when the call is unconstrained. Setting `due_before` on `qbo_accounting_get_ap_aging_detail` to the forecast horizon gives the timing of what leaves, with rows bucketed by due date and credits held separately. QuickBooks also provides receivables aging and recurring costs.

**Shopify cash appears too early.** Order dates were used in place of payout dates, which makes the forecast optimistic by exactly the settlement lag, the gap between an order and its payout. The skill illustrates this with USD 40,000 in weekly orders: a two-day payout delay and a weekly settlement cycle produce very different 30-day pictures. Claude should pull orders, payouts and the payout schedule, and model when payouts arrive, since this is often a commerce business's largest inflow.

**Shopify orders load but payouts fail.** The Shopify connector's scopes exclude Shopify Payments. Claude then asks the owner whether payouts are daily or weekly and how many days they lag, models from the answer, and credits the owner for the timing in the Sources line. Inferring a lag from order dates or another store's norm is forbidden.

**A reimbursement shows up twice.** Reimbursements from Ramp may also live in Expensify and are counted once. Ramp additionally exposes business and treasury account balances with history, giving an owner who banks there a sourced opening balance.